Where the trusted certificate authority (CA) comes from decides how to set up an `https://` route on `mcp-proxy` in the Claude Enterprise MCP tunnel stack. For a public CA, or one that you added to the image, turn on `upstream.tls.include_system_cas`, which is `false` until you set it to `true`. For a CA bundle that you mount in the proxy's container, put the bundle's path in `upstream.tls.ca_file`, which starts with no value. Leaving both at their defaults doesn't meet the route's requirement, since one of the two is needed.